A policy researcher wants his saved literature-review routine to start including publication dates. The routine is a skill he created in Claude Desktop for Claude for Government, and Claude in Chat can't edit a saved skill directly, so he has it produce a replacement.

He describes the change and asks for four things, for example: "Add publication dates to each entry. Read the skill's `SKILL.md`, write the whole updated skill to a new file named `SKILL.md`, keep the skill's name, and show me the file." He then reads the file, selects **Save plugin** or **Update** on it, and confirms. The update can't be undone, which is why reading comes first. On Windows this needs Claude Desktop 4.16336.0 or later, and versions earlier than 19.39161.0 show **Save skill** instead of **Save plugin**.